**The `multiagent` parameter**

`multiagent` is the parameter of `client.beta.agents.create` that makes a Claude Managed Agents (beta) agent a coordinator, meaning an agent that delegates to others within one session. The block has `"type": "multiagent_20261001"` and separate `subagents` and `workflows` sub-blocks, each set to `"type": "enabled"` in this Python example:

```python
lead = client.beta.agents.create(
    name="Research lead",
    model="claude-opus-5-6",
    multiagent={"type": "multiagent_20261001",
                "subagents": {"type": "enabled", "predefined_agents": [{"type": "self"}]},
                "workflows": {"type": "enabled"}},
)
```

The `{"type": "self"}` entry lets the lead delegate to copies of itself.